An application that builds a new JSON output schema for each Claude request can use up its organization's share of compile time. Requests may then fail before Claude runs, including ones whose schema has been compiled in the past. Sending fewer distinct schemas, or trying again later, addresses the problem. The status depends on the platform: Amazon Bedrock and Claude Models on Google Cloud (Google managed) return a 529 error for this case, while the usual response is a 429 `rate_limit_error` with the code `schema_compilation_rate_limit_exceeded`.